**What the browser use token figures leave out**

The browser use tool's token figures, about 6,600 input tokens for `browser_toolset_20260801` with default members, describe that toolset only. A Claude API request that also includes the computer use tool, the bash tool, the text editor tool or tools you define yourself pays for those separately. Each has its own token costs, and these are documented on the respective tool pages.